**Handover note: maintaining a closed roster of agents**

You are taking over a lead agent on Claude Managed Agents (beta) that is meant to work only with agents we chose. It uses the `multiagent_20261001` type, which isn't available on Amazon Bedrock.

**How sessions start.** Our Python code passes `agent=lead_agent.id` and `environment_id=environment.id` to `client.beta.sessions.create`. Subagents aren't named in that call. The lead delegates as needed to the agents in its `subagents.predefined_agents` list. By default it could also delegate to inline agents, which are unsaved agents defined at the moment work is handed out.

**Why inline agents are off.** We limit each listed agent by declaring only the MCP servers it needs in its definition. That method doesn't work on an inline agent. So `inline_agents` is `{"type": "disabled"}` under `subagents` and also under `workflows`, the setting for background programs that run many agents. Keep both disabled, and never empty either `predefined_agents` list: with inline agents off, each list needs at least one agent, and an empty one fails with a 400 error.

**Adding members.** The `subagents` list accepts up to 20 unique agents, and the `workflows` list accepts another 20. If the goal is to run three reviews at once, one reviewer entry is enough, because the lead can call multiple copies of a subagent within the session's thread limit.

**Releasing a subagent change.** Updating the subagent's definition is half of the job, since the lead stays on the version it has pinned. Follow it with an update to the lead whose `subagents.predefined_agents` list references the new version, using an entry of the form `{"type": "agent", "id": agent.id, "version": agent.version}`.